**Seeing debug logs from the Zoom Meeting SDK on the web**

A developer who wants log output while building with Zoom's Meeting SDK for Web turns it on at initialization. The Zoom plugin for Claude demonstrates the step in its testing guide. First, `ZoomMtgEmbedded.createClient()` returns a client; that client is then initialized with options including `zoomAppRoot` and `language`:

```javascript
client.init({
  debug: true,
  zoomAppRoot: document.getElementById('meetingSDKElement'),
  language: 'en-US',
});
```

The setting responsible for the logging is `debug`, given the value `true`.